Auditors visiting a furniture manufacturer ask how the company has configured Claude. Gareth, the operations manager and an Owner of the company's Claude Enterprise organization, would rather hand over a file than copy out each setting by hand.

He can get that file from the security center, the page in Organization settings that Anthropic released in beta for Claude Enterprise on November 5, 2026. Owners and the Primary Owner can download the page as a report for auditors. The page covers Claude's security settings for chat, Cowork, and Claude Code, and shows each control's current value and the recommended value where there is one. Gareth opens the security center, downloads the report, and gives it to the auditors. He doesn't present it as a certificate, because Anthropic states that the security center is guidance, not a certification or a guarantee of compliance with any law or standard.